Knitters in a pattern-sharing chat community can type `/language` to tell the helper bot how they want to be answered. The bot saves the choice but never passes it on, leaving Claude Opus 5.6 to guess from messages full of English stitch abbreviations.

When users pick a language at runtime, that choice should be interpolated into the system prompt, the instruction sent in the Messages API `system` parameter. Counting on Claude to infer it from the user's message is the approach to avoid. In the Python SDK:

```python
import anthropic

client = anthropic.Anthropic()
chosen_language = "German"  # saved from the /language command

message = client.messages.create(
    model="claude-opus-5-6",
    max_tokens=1024,
    system=f"Always respond in {chosen_language}, regardless of the language the user writes in.",
    messages=[{"role": "user", "content": "k2tog = ?"}],
)

print(message.content)
```

The variable carries each member's saved setting into the request.